**Q: I'm on the security team. How do we get Claude Code data into our own monitoring and log tools?**

There are two routes. Claude Code can export session, token and cost metrics to your observability stack using OpenTelemetry. The second route, the Compliance API, is available on Claude Enterprise. It lets security teams pull activity and audit logs into a SIEM (security information and event management system). It also lets them pull Claude Code session records from the CLI and the desktop app for audits and eDiscovery.